The dedicated Amplitude user is the account that an admin creates and signs in as when adding Claude Tag's Amplitude connector through **Sign in to Amplitude as Claude**. Its role needs care, because this route gives Claude Amplitude's MCP tools, and those tools can create and edit charts, dashboards, and cohorts as well as read them. In each Amplitude project, the admin should give this user the most limited role that covers what the channels need, such as Viewer.